**More than sixteen labels for usage**

A consultancy labels Claude Desktop usage by client and has 30 active clients. The operations manager, Tom, has been merging small clients into shared labels because only 16 fit.

The setting involved is `usageTags`, a beta managed configuration key. Claude Desktop v20.24353.0 (2027-01-05) raised its limit from 16 tags to 64, so all 30 clients can have a tag of their own.

Tom has to consider app versions first. When the list holds more than 16 tags, older versions of Claude Desktop offer no tags at all, and they can block WSL (Windows Subsystem for Linux) sessions. A consultant on an earlier release would therefore lose even the tags that were available before. Tom keeps the list at 16 until every laptop runs v20.24353.0 or later, then expands `usageTags` to 30 entries.